**Sometimes Claude runs a search before replying and sometimes it just answers. I never told it to search. What's deciding that?**

Claude is. The term for this is agentic context: context that Claude decides to get before answering. Using a search tool is one example. Claude looks something up rather than relying on parametric memory, which is the knowledge built into its weights during training, or on the context it already has.

Claude makes this decision on every turn, choosing between answering from what it already knows and reaching outside for more. That's why one message in a conversation can lead to a search while the next gets a direct reply. How readily Claude reaches for more context depends partly on the effort setting.